**Q: I'm writing an app that consumes results from the MCP tutorial's Ruby weather server. Which fields can I count on from `get_alerts`?**

A successful result is an object with one required property, `alerts`. That property is an array, described in the tool's output schema as "Active alerts, empty if there are none". Each item is an object with five required string fields:

- `event`: the kind of weather event
- `area`: the area the alert covers
- `severity`: how severe the event is
- `description`: what is happening
- `instructions`: what people in the area should do

In the Ruby MCP SDK code for this Model Context Protocol server, the item schema ends with:

```ruby
required: ["event", "area", "severity", "description", "instructions"]
```

Check for error results separately. They are exempt from output schema validation, so this shape isn't promised when the tool fails to fetch alerts.